**Q: Our analysts don't want notes or outlines from the model. They want it to do the whole analysis and deliver the final spreadsheet or slide deck. Where would you begin?**

Consider starting with Claude Fable 5.2 (`claude-fable-5-2`). Analysis carried through to a finished document, spreadsheet, or deck is one of the example use cases for it, alongside multistep deep research and agent sessions that run for hours.

Fable 5.2 is the starting point when work needs the highest available capability. It is built for demanding reasoning and long-horizon agentic work, and it is Anthropic's most capable model open to all customers. Most workloads start with Claude Opus 5.6, so benchmark tests built from your analysts' actual prompts and data are the way to confirm which model your work calls for.